A developer porting a flashcard generator to Swift knows his model by its API ID, `claude-opus-5`, and keeps a handwritten table of what each model accepts. He wonders how that maps to the iPhone app and how newer models will appear.

The constants in Claude for Foundation Models, the beta Swift package that adds Claude to Apple's Foundation Models framework, can replace the table. Each `ClaudeModel` constant mirrors an API model ID, so `claude-opus-5` is written `.opus5`, and each one carries its model's capabilities. With `auth` holding his credential:

```swift
ClaudeLanguageModel(name: .opus5, auth: auth)
```

When new models arrive, they come as additional constants in package releases, so he updates the package to get them. Inspecting `ClaudeModel` in Xcode shows which constants are currently available.